**Q: What URL do I hit to get a list of our Code Artifacts from Anthropic's Compliance API, and is it a POST with some filter body?**

It is a GET, and you don't need to send a body. The List Code Artifacts endpoint of the Compliance API is at `https://api.anthropic.com/v1/compliance/apps/code/artifacts`, and it returns Artifacts owned by organizations under your parent organization. The simplest call sends only headers, with no query parameters and no request body:

```bash
curl https://api.anthropic.com/v1/compliance/apps/code/artifacts \
    -H 'anthropic-version: 2026-10-21' \
    -H "Authorization: Bearer $ANTHROPIC_COMPLIANCE_API_KEY"
```

Filtering is done with optional query parameters: `limit` (default 20, maximum 100), `organization_ids[]`, `user_ids[]`, `updated_at` and `page`. The list excludes Artifacts that were permanently deleted, removed by data retention, or owned by a child organization that has since been deleted.